A plugin name can be unavailable in a Claude Enterprise marketplace even though no plugin listed by the Plugins API uses it, because an unlisted plugin may hold it. An identically named upload still running against that marketplace has the same effect. Retrying with backoff is the first response, and a conflict that continues beyond a few minutes calls for a different manifest `name`. Both causes surface on `POST /v1/organizations/plugins` as a `409` that has no `error_code`.